During code review at a company that makes a meeting-scheduler bot, two Go developers disagree on how to resend a Claude API request stored as raw JSON. One has reached for the SDK's general-purpose substitution function, and the other finds that it hides what the code is doing.

For rebuilding parameters from raw JSON, the Anthropic Go SDK's preferred function is `param.SetJSON`. The more general `param.Override[T](any)`, which sends a custom value instead of a struct, needs its type parameter spelled out. `param.SetJSON` doesn't, and it makes the round-trip intent explicit to anyone reading the code.

```go
var params anthropic.MessageNewParams
if err := params.UnmarshalJSON(b); err != nil { // b is the stored JSON
	panic(err)
}
param.SetJSON(b, &params)
```

Before switching, they confirm the SDK version that the project uses, since `param.SetJSON` requires SDK v1.20.0 or later.